"Security is one thing, but does the vendor hold any standard that is about AI itself?" A board member at a publishing house puts this question to the product manager who proposed building an editing tool on the Anthropic API. The product manager has a general security answer ready but nothing specific to artificial intelligence.

ISO/IEC 42001:2023 is the credential to cite. It covers AI Management Systems, and Anthropic maintains it for its commercial products, among them the Anthropic API and Claude for Work. It sits alongside ISO 27001:2022, which addresses a different subject, Information Security Management, so the product manager can present the two as separate items.

The statement applies to commercial products; consumer plans such as Claude Free, Pro and Max are treated separately. Copies of the compliance documentation can be requested through Anthropic's Trust Portal.